**Q: Which Claude Code versions brought Sonnet 4.6 and the claude.ai connectors?**

They came in two consecutive releases. Claude Code 2.1.45 added support for the Claude Sonnet 4.6 model. The next release, Claude Code 2.1.46, added support for using claude.ai MCP connectors in Claude Code, and that was the only item listed in its changelog entry. If you are checking whether an installation has these features, 2.1.45 is the version that introduced Sonnet 4.6 support, and 2.1.46 is the one that introduced the claude.ai MCP connectors.